Two tiny tools and conversations of three turns make up a coffee roaster's subscription assistant on the Claude API. Its developer has scheduled a sprint to add every cost technique available, and most will probably not fit.

Each lever needs a certain workload shape. Tool search pays only when tool schemas are large enough; under roughly 10K schema tokens the search step is overhead. Context editing and compaction, which deal with bulky results piling up, need long enough loops. Code execution needs numeric work to do.

The worked example in Anthropic's cookbook had small schemas, short loops and no numeric work, so most levers earned no place, and those that came closest on cost each gave back a correct answer. Profiling where the assistant's spend goes shows which few levers deserve a test.